Current value, change, target and status are the four items a dashboard reader should see for every key L1 metric (a health indicator such as activation or revenue), and they make up the second row. Directly beneath, a visual funnel reveals how much drop-off happens at each stage. The fourth row reports on active A/B tests and on recently launched features, with early metrics for them. These row contents come from the dashboard layout in the metrics-review skill of Anthropic's product-management plugin.